# Timeline of One Call to `executeAuthorizedChain`

In the partner-built Zoom plugin (anthropics/knowledge-work-plugins), the authorization-patterns reference offers this function for a developer's own backend, to run several Zoom API calls as one chain:

```javascript
async function executeAuthorizedChain(operations, accessToken) {
  const tokenInfo = await getTokenInfo(accessToken);
  const tokenScopes = tokenInfo.scope.split(' ');

  const validation = await validateChainPermissions(operations, tokenScopes);
  if (!validation.valid) {
    throw new Error(validation.message);
  }

  const results = [];
  for (const op of operations) {
    console.log(`Executing: ${op.name}`);
    try {
      const result = await op.execute(accessToken, results);
      results.push({ name: op.name, success: true, data: result });
    } catch (error) {
      if (error.response?.status === 403) {
        throw new Error(`Authorization failed at step "${op.name}": ${error.response.data.message}`);
      }
      throw error;
    }
  }
  return results;
}
```

**Before the call.** Each operation is an object holding `name`, `requiredScopes` (the OAuth permissions it needs) and an async `execute(token, previousResults)`. The example `userMeetingChain` has two: `createUser`, needing `user:write:admin`, and `createMeeting`, needing `meeting:write:admin`.

**First, scopes are read.** `getTokenInfo` supplies the token's scope string, which is split on spaces into a list. That helper decodes Server-to-Server tokens, but it throws for opaque user OAuth tokens, whose scopes must be stored during token exchange.

**Second, the whole chain is validated.** `validateChainPermissions` merges every step's scopes into a Set and compares them with the token's. It returns `{ valid: true }`, or `valid: false` with `missingScopes` and a message beginning "Cannot complete operation chain. Missing scopes:". A failure throws before anything executes.

**Third, steps run in sequence.** Each receives the access token and the accumulated results. In the example, `createMeeting` looks up the `createUser` entry to learn the new user's ID.

**If a step fails,** an HTTP 403 is rethrown as a new error that names the step and carries the API's message. Any other error propagates unchanged.

**Last,** the array of results is returned.